The product manager for a language-learning app has a crowded week. He wants to know where new users drop out of signup, whether they come back afterward, and how different groups of users behave. He also suspects some of the tracked events are messy.

The Mixpanel connector for Claude covers that whole list for a team whose data lives in Mixpanel. On the analysis side, it lets him run three kinds of analyses in Claude: funnel, retention and segmentation. For the messy tracking, he can explore his event taxonomy, manage Lexicon metadata and resolve data quality issues. The connector also lets him analyze session replays. He adds it from its listing in the Claude marketplace on claude.com with "Add to Claude," and can then do this work directly in Claude.